A business development associate at a wealth firm gets off the phone with someone who may become a client. The person has promised to send statements but nothing has arrived. The associate wonders whether she has to wait for paperwork before starting the file.

She does not. The `prospect-intake` skill in Claude for Financial Advisors, a plugin for Claude Cowork, starts a new prospect's intake with or without their files in hand. A request that names a new prospect and attaches no documents is a normal starting point. The reason is the order of work: Step 1 of the skill searches the connected tools, the firm's own software linked to Claude through third-party connectors. She can give the prospect's name today and let the intake begin from that search.